**The competitive-analysis skill: purpose, triggers and first steps**

Anthropic's GitHub repository anthropics/financial-services contains a Market Researcher agent plugin, and one of its skills, a set of written instructions for Claude, is called competitive-analysis. The file is at `plugins/agent-plugins/market-researcher/skills/competitive-analysis/SKILL.md`. It describes itself as a framework for building competitive landscape decks, meaning slide presentations that cover market positioning, competitor deep-dives, comparative analysis and strategic synthesis.

The skill's description lists the requests it is meant for: a competitive landscape, a competitor analysis, a peer comparison, a market positioning assessment, a strategic review or an investment memo deck. Informal wording also counts. Phrases such as "who are the competitors to X", "benchmark X against peers" and "build a market map" trigger it as well.

Two environments are supported. In the PowerPoint add-in the deck is open live, and slides are built directly into it. In chat the result is a generated `.pptx` file, or slides built into a file that the user uploaded. The skill tells Claude to work out which environment it is in before starting, since the mechanics differ between the two while the workflow stays the same.

That workflow opens with questions. In Phase 1, before any research or slide-building, the skill directs Claude to use the `ask_user_question` tool to pin down what the user actually wants, and not to guess. The tool takes up to 4 questions, and the skill asks for them to be gathered in one round if possible. Its reasoning is that the term covers very different products: a 20-slide peer benchmarking deck and a 5-slide market map are both "competitive analysis", yet they take completely different shapes.